**Does the `thinking` object have some intensity option on Claude Sonnet 5.6? I can't find where to dial the reasoning up or down.**

The dial is in a different field. On Claude Sonnet 5.6, `thinking` is either omitted or set to `"adaptive"`, and it accepts no budget. The amount of thinking is governed by effort, a level that you pass inside `output_config`. No other request parameter controls how much this model thinks. In Python:

```python
client.messages.create(
    model="claude-sonnet-5-6",
    max_tokens=4096,
    messages=[{"role": "user", "content": "..."}],
    output_config={"effort": "medium"},
)
```

The levels are `low`, `medium`, `high`, `xhigh` and `max`, and the default on Claude Sonnet 5.6 is `medium`. Choose `low` when you want thinking kept to a minimum.